A recipe-sharing community filters comments with a banned-word list. It blocks "you killed it with this lasagna" and lets veiled threats through. The developer wants Claude to judge comments against the community's own rules.

For content moderation with the Claude API, the prompt has to let Claude interpret the application's requirements correctly. Anthropic's Python example, `moderate_message(message, unsafe_categories)`, asks whether the message warrants moderation. It wraps the user's text in `<message>` tags and lists the unsafe categories, one per line, in `<categories>` tags. The opening part looks like this:

```python
unsafe_category_str = "\n".join(unsafe_categories)

assessment_prompt = f"""
Determine whether the following message warrants moderation,
based on the unsafe categories outlined below.

Message:
<message>{message}</message>

Unsafe Categories:
<categories>
{unsafe_category_str}
</categories>
"""
```

The full prompt continues with instructions for a JSON reply. Because `unsafe_categories` is a parameter, the developer can customize the list, with entries such as "Hate" or "Violent Crimes", while the prompt wording stays the same.